Priya maintains a Python service built on the Claude Agent SDK. She wants it to run cleanup code when a session ends, and a colleague's TypeScript project already does this. Before porting his code, she needs to know whether Python offers the same events.

Hooks are callback functions that run your code on agent events, and the two SDKs don't offer the same set. Only ten hook events exist in both the Python and TypeScript SDKs: `PreToolUse`, `PostToolUse`, `PostToolUseFailure`, `UserPromptSubmit`, `Stop`, `SubagentStart`, `SubagentStop`, `PreCompact`, `PermissionRequest` and `Notification`. Every other event is TypeScript-only, including `SessionStart` and `SessionEnd`.

Her colleague's `SessionEnd` callback therefore has no Python equivalent to register. Priya can write that part with the TypeScript SDK, or design around the ten shared events. `Stop`, for example, fires in Python when agent execution stops.